**Minimal curl for a week of daily Claude API usage?**

*Console org, admin key ready. Shortest working request, please.*

Call the usage endpoint of the legacy Usage and Cost API and put three things in the query string: the start time, the end time and the bucket width.

```bash
curl "https://api.anthropic.com/v1/organizations/usage_report/messages?\
starting_at=2025-01-08T00:00:00Z&\
ending_at=2025-01-15T00:00:00Z&\
bucket_width=1d" \
  -H "anthropic-version: 2026-10-21" \
  -H "x-api-key: $ANTHROPIC_ADMIN_KEY"
```

Here `starting_at` and `ending_at` cover seven days, January 8 to January 15, 2025, and `bucket_width=1d` totals the usage per day. The Admin API key goes in the `x-api-key` header, next to `anthropic-version: 2026-10-21`. This legacy API is supported for Claude Console organizations; new integrations should use the beta Usage and Cost Analytics API.